**Q: I copied one of our Claude Desktop extensions as the starting point for a second tool. Can both keep the same name in the manifest?**

No. When an Owner or Primary Owner on a Team or Enterprise plan uploads a custom desktop extension, packaged as an MCP Bundle (`.mcpb`, or MCPB), the `name` field in its `manifest.json` must not overlap with any existing MCPB. Every distinct MCPB or desktop extension needs a unique name. Change `name` in the copied manifest before you upload the second tool through Organization settings > Connectors > Desktop. Keeping `name` unchanged is right only when you are uploading a new version of the same extension, with its `version` field incremented.